Jonas runs an MCP server that reindexes a large library catalogue. His workaround for slowness is to return an ordinary tool result saying "started, check back later", which clients mistake for the real answer.

The MCP Tasks Extension offers a proper signal. In SEP-2663 (created 2026-04-27, Final, with the current MCP specification authoritative for later changes), a server returns `CreateTaskResult` in place of the request's standard result shape to indicate that the request will be processed asynchronously:

```typescript
// resultType: "task"
type CreateTaskResult = Result & Task;
```

The `resultType` of `"task"` lets clients tell it apart from a normal `CallToolResult`, and the `Task` fields include the `taskId` to poll. Currently `tools/call` is the only supported method, and Jonas's server MUST NOT return `CreateTaskResult` to a client that did not include the `io.modelcontextprotocol/tasks` capability on that request.